# Header-driven throttling or a request queue: two Zoom API strategies compared

The rate-limiting guide in the rest-api skill of the partner-built Zoom plugin (Anthropic's knowledge-work-plugins repository) offers two ways to pace Zoom API calls.

| | Strategy 2: Proactive Throttling | Strategy 3: Request Queue |
|---|---|---|
| Example | `throttledRequest(url, options)` | `ZoomRateLimitedQueue` |
| Purpose | Slow down before limits are hit | High-volume apps with many concurrent requests |
| Input | Response headers | Constructor arguments |

**Throttling reacts to what Zoom reports.** After each response it reads `X-RateLimit-Remaining`, `X-RateLimit-Limit` and `X-RateLimit-Category`, substituting 999 when the first or second is absent. It acts only under 10% quota, then works out the time until reset:

```javascript
if (remaining < limit * 0.1) {
  const resetTs = response.headers.get('X-RateLimit-Reset');
  if (resetTs) {
    const waitMs = (parseInt(resetTs) * 1000) - Date.now();
```

With a limit of 60, a remaining count of 55 passes straight through, while 5 triggers the check. The function sleeps for `waitMs` only if it is positive and under 10,000 ms. If Zoom sent no `X-RateLimit-Reset`, the pause is a flat 1,000 ms.

**The queue sets its pace in advance.**

```javascript
constructor(requestsPerSecond = 10, minDelayMs = 100) {
  this.queue = [];
  this.running = 0;
  this.maxConcurrent = requestsPerSecond;
  this.minDelayMs = minDelayMs;
  this.processing = false;
}
```

Despite its name, `requestsPerSecond` becomes the cap on requests running at once. `minDelayMs` is the pause after each dispatch, and also the wait while no slot is free. The guide describes `new ZoomRateLimitedQueue(10, 100)` as processing 10 requests per second at most. A call goes in as ``queue.add(() => zoom.request('GET', `/users/${id}`))``, which returns a promise, and `Promise.all` collects the results.